A finance student studies a table of peer companies and their figures. He can read each row, but he cannot see at a glance where the middle of the group lies or how wide the spread is.

In the initiation report built by Task 5 (Report Assembly) of the initiating-coverage skill, that summary is required. The skill, part of the equity-research plugin in Anthropic's anthropics/financial-services repository, says the comparable companies table, or comps table, must include a statistical summary with five values:

- maximum
- 75th percentile
- median
- 25th percentile
- minimum

The Task 5 reference abbreviates these as "max/75th/median/25th/min". It raises the requirement both as a pitfall, "Missing statistical summary", and as a success criterion calling for a comprehensive comps table. A peer table without these five values does not meet the skill's standard.